**Q: I inherited a repo that calls Claude on AWS, and the word "Mantle" is all over it. What is that thing?**

It marks the client for Claude in Amazon Bedrock, which serves the Messages API on the `bedrock-mantle` endpoint. The Anthropic client SDK supports that service through a Bedrock-specific package or module, and you reach it with a dedicated client whose name depends on the language:

| Language | What you use |
| --- | --- |
| Python | `AnthropicBedrockMantle` |
| TypeScript | `AnthropicBedrockMantle` |
| C# | `AnthropicBedrockMantleClient` |
| Go | `bedrock.NewMantleClient` |

Python and TypeScript share a class name, C# adds a `Client` suffix, and Go gives you a constructor function in its `bedrock` package. Once built, the client sends the same request body shape as the Claude API.